**Which Claude Code feature needs both passthrough and focus events in tmux**

Turning on both passthrough and focus events in tmux is part of what lets a Claude Code mod draw its `Image` inside tmux. The relevant `~/.tmux.conf` lines are:

```bash
set -g allow-passthrough on
set -g focus-events on
```

Once they are saved and loaded with `tmux source-file ~/.tmux.conf`, three steps remain: detaching from tmux, reattaching, and restarting Claude Code. Drawing inside tmux has further requirements beyond this pair of options, and the mod's `Image` depends on those too.